**We put a transaction-mode connection pooler in front of Postgres. Can all database traffic from self-hosted Claude Managed Agents go through it?**

Not all of it. With `store.backend: postgres`, the server has three connection strings beyond the main `store.database_url`, and each falls back to that main value when unset:

- `store.control_database_url` serves the server's own upkeep connections, such as its heartbeat.
- `store.listen_database_url` serves the single connection on which the server listens for notifications.
- `store.migrate_database_url` is what the server's `migrate` command uses.

A pooler in transaction mode can't carry the listen connection or the migrate connection. If `store.database_url` points at such a pooler, give those two their own strings that avoid it, using `CMA_STORE__LISTEN_DATABASE_URL` and `CMA_STORE__MIGRATE_DATABASE_URL`.